`error.details.error_code` is the field of an error response body in which the Claude API's beta Create Federation Issuer endpoint reports its endpoint-specific error code. The endpoint, `POST /v1/organizations/federation_issuers`, registers an OIDC issuer that an organization trusts for workload identity federation. When it fails with `sandbox_egress_restricted`, which comes with HTTP status 403, that string is the value stored at this path.